**Worked example: improving a `pdf-editor` skill after real use**

The skill-creator skill in Anthropic's anthropics/financial-services repository (financial-analysis vertical plugin) uses a `pdf-editor` skill as one of its examples. That skill handles queries like "Help me rotate this PDF" and stores a `scripts/rotate_pdf.py` script as a bundled resource. Suppose a user has just tried it and asks for improvements. Skill-creator calls this Step 6, iteration, its last step, and notes that such requests often arrive right after use, with fresh context of how the skill performed.

The four-step iteration workflow applies directly. First, the skill is used on real tasks: the user rotates several PDFs. Second, struggles or inefficiencies are noticed; in this scenario, the rotation script is not being put to use. Third, the author identifies how SKILL.md or the bundled resources should be updated. The body of SKILL.md is meant to contain instructions for using the skill and its bundled resources, so the fix belongs there: an instruction on running `scripts/rotate_pdf.py`. Fourth, the change is implemented and the skill is tested again.

To share the revised skill, the author runs the packaging script on the skill folder, here with the optional output directory as the second argument:

```bash
scripts/package_skill.py <path/to/skill-folder> ./dist
```

Before producing a package, `package_skill.py` automatically validates the skill. Its checks cover YAML frontmatter format and required fields, skill naming conventions and directory structure, description completeness and quality, and file organization and resource references.